# How to set up user profiles on the Claude API

User profiles let Anthropic distinguish the traffic of each end customer, meaning each customer who uses Claude through your product or platform. Setup has two steps for every organization and a third step that applies only to some.

## 1. Create profiles and attribute requests

Create one user profile for each end customer. Anthropic assigns the profile an opaque ID, which contains none of the details you supplied when creating it. Send that ID on every request you make for that end customer.

## 2. Verify the attribution

Check that your end customers' requests actually carry a user profile ID.

## 3. Handle zero data retention, if you offer it

This step applies when you offer your end customers zero data retention (ZDR) in promptable offerings on certain models. It has three parts, in this order:

1. Accept terms that cover your end customers' traffic.
2. Check which end customers are eligible.
3. Split your traffic into workspaces.

One variation affects the eligibility check. If Anthropic has told you that your end customers apply to Anthropic for ZDR, you don't check their eligibility yourself.

## Scheduling the work

Although ZDR is listed third, it doesn't have to wait. You can begin it while profile creation and the verification check are still unfinished, so one group can work on the terms while another writes the code that sends profile IDs.